**When `claude_code.internal_error` is not emitted**

The `claude_code.internal_error` event is Claude Code's OpenTelemetry record of an unexpected internal error that it caught, carrying the error class name and an errno-style code. Claude Code withholds it in four situations: when it runs against Amazon Bedrock, when it runs against Google Cloud's Agent Platform, when it runs against Microsoft Foundry, and when `DISABLE_ERROR_REPORTING` is set. In any of these cases the event is absent from the monitoring backend even though telemetry export is turned on.